After lunch, a backend developer named Oskar sent a new message to the Claude Code session he had left an hour earlier. It answered, but the commits from that morning were missing from the checkout.

His company runs a Claude Code self-hosted environment (public beta on Team and Enterprise plans), and the operators start runners with `--release-idle-session-min 30`. That flag makes a runner release any session that stays idle for 30 minutes, freeing the slot for others. A released session does resume at its next message, but without the work it hadn't pushed. Oskar's morning commits existed only on the runner, so they didn't come back. On runners with this setting, he has the session push its work before he steps away for longer than the idle limit.